Changing your mind about **Never for this plugin** is possible in Claude Code. That choice in the **LSP plugin recommendation** dialog ends the install offers for one language server plugin. To have the plugin offered again, find its `name@marketplace` id, such as `typescript-lsp@claude-plugins-official` for the official TypeScript and JavaScript code intelligence plugin, and delete it from `~/.claude.json`, where Claude Code keeps its configuration. The list to edit there is `lspRecommendationNeverPlugins`.